Picture one colleague buying the subscription in Google Cloud Marketplace and another trying to enable the services for Claude Models on Google Cloud (Anthropic managed). If the second person's `gcloud services enable` run can't locate the service that attributes usage to the subscription, the fix is to rerun it under the purchasing account. Reaching out to the Anthropic account representative is the alternative. The service in question is `anthropic-managed-claude.cloudpartnerservices.goog`.